**Error code `credential_limit_exceeded`: meaning and fix**

The code `credential_limit_exceeded` arrives with HTTP status `400` from the Claude Tag API, a beta that only Claude Enterprise organizations can use. It appears in `error.details.error_code`, next to this message:

```text
the bundle holds as many credentials as it can
```

The Bundle named in the request has reached its credential limit. There are two remedies: delete one of the Bundle's credentials before trying again, or use another Bundle. A deleted credential can't be brought back, so choose it carefully.